Dr. Nick Yuan, a co-founder of the AI learning company Solvely, described his company's relationship with Anthropic in terms of shared purpose. "What really resonates with us is Anthropic's broader mission," he said in Anthropic's case study. He added that working with Claude feels like a true partnership, and that Solvely is collaborating with a team that shares its commitment to making education more accessible and equitable for everyone.